The project conversation in Claude Code Projects is the one place to send work as it comes up. Paste in a bug report, a stack trace, or a list of tasks, and Claude either starts a thread (a separate session for one piece of work) or hands the item to the thread already working in that area. Quick questions get answered right in the conversation. The feature is a public beta on Pro, Max, Ultra, Team, and Enterprise plans.